Unfinished work and an idle session can coexist in Claude Managed Agents. An agent might be between tools that execute in parallel, held up until a `user.tool_confirmation` arrives, or expecting a `user.custom_tool_result` from the application. If the consumer quits at such a moment, it stops before the agent is done and misses the events that follow. What separates these pauses from a real ending is the `stop_reason` carried by each `session.status_idle` event, so the loop reads it before breaking.